What will the new hire have built, shipped or changed after 12 months? Anthropic's Small Business plugin has Claude answer that question in one paragraph of a job post, so that the list of responsibilities that follows is anchored in a picture of success. The Job Post Structure Guide in the plugin's job-post-builder skill names this paragraph About the Role and places it third.